# Code Review: A Claude Code Hook That Runs Too Much

**The change.** A teammate wants checks to run after Claude edits code and adds this hook to `.claude/settings.json`. The team's script `after-edit.sh` runs the formatter, the linter and the full test suite.

```json
{
  "hooks": {
    "PostToolUse": [
      {
        "matcher": "Edit|Write",
        "hooks": [
          { "type": "command",
            "command": "${CLAUDE_PROJECT_DIR}/.claude/hooks/after-edit.sh",
            "args": [] }
        ]
      }
    ]
  }
}
```

**Comment 1, approved: the registration.** A `PostToolUse` entry with the matcher `Edit|Write` is the right shape for checking files after each edit. The empty `args` list is good too, since it makes Claude Code run the script directly instead of through a shell. Remember to run `chmod +x` on the script so that it is executable.

**Comment 2, change requested: the test suite.** A hook runs on every action that matches it. During implementation most of Claude's actions are file edits and shell commands, so the build phase is where hooks can fire most often. Keep this script fast and limit it to the file that changed. Move the full test suite to the commit or the pull request, where heavier checks belong.

**Comment 3, approved: formatting and linting.** Running the formatter and linter after file edits is a proper job for a build-phase hook, because drift then never accumulates.

**Comment 4, follow-up ideas.** Build-phase hooks can also block edits to protected paths such as generated classes or a frozen package, keep credentials out of the diff, and stand behind any skill (a folder of policy instructions for Claude) whose policy allows no exceptions.